**`ClientBuilder::from_env()` and `.add_tool(...)` in a Rust async tools program**

`anthropic::ClientBuilder::from_env()` begins the client setup in the Claude Rust SDK, and `.max_retries(10)` gives the client 10 retries. `.add_tool(...)` is where the wait tool gets declared. Async tools on the Messages API require that tool: Claude calls it when it has nothing to do or say until a slow tool's result arrives. Here its longest single wait is 600 seconds.

```rust
anthropic::ClientBuilder::from_env().max_retries(10).build()?
```

```rust
.add_tool(WaitTool20261101::new().max_wait_seconds(600))
```